`anthropic.String(response.Container.ID)` converts the container id from a Messages API response into the value that a follow-up request's `Container.OfContainers.ID` accepts in the Anthropic Go SDK. The field `response.Container.ID` is a plain string, and it equals `""` whenever the response has no container. Make the assignment only after confirming that the string is non-empty. `OfContainers` is the variant used with Agent Skills.

```go
if response.Container.ID != "" {
    next.Container.OfContainers.ID = anthropic.String(response.Container.ID)
}
```